Timing decides whether a third-party callback address needs proof of ownership. Registered before the app is published, a callback hosted by your authentication vendor is accepted without proving the vendor's domain, since only the homepage's domain is checked. Added after the app goes live, any non-local address has to be on a proven domain, and the homepage does too. That is why the pre-publication checks for Sign in with Claude (beta) include registering every redirect URI that you need.